A wealth adviser has a client meeting tomorrow, and the client has asked about a company the adviser doesn't follow. He needs a short briefing: what analysts expect, how the business is doing and how the shares have moved.

The LSEG Financial Analytics Plugin, a partner-built plugin in Anthropic's `anthropics/financial-services` repository, covers those three items with one command:

```
/research-equity
```

It generates an equity research snapshot containing consensus estimates, fundamentals and price performance. The domain knowledge comes from the plugin's `equity-research` skill, which covers IBES consensus interpretation (reading the analyst consensus estimates), fundamental analysis and valuation metrics. Using the plugin requires valid LSEG MCP Server credentials and LSEG data entitlements for the relevant products. The repository also says that users are responsible for verifying outputs, so the adviser checks the snapshot before the meeting.